`Anthropic::ArrayOf` names the element type of an array and does not take size limits. In a structured outputs model for the Claude Ruby SDK (a class describing the JSON schema that Claude's response follows), `min_items:` and `max_items:` are keywords of the `required` or `optional` declaration. They come after the array type's closing bracket, as in this field declared for three to five `FamousNumber` entries:

```ruby
class FamousNumber < Anthropic::BaseModel
  required :value, Float
end

class Output < Anthropic::BaseModel
  required :numbers, Anthropic::ArrayOf[FamousNumber], min_items: 3, max_items: 5
end
```